Rakuten natively supported mobile for the agents it built on Claude Managed Agents, so employees could speak to agents by voice and assign tasks on the go. Yusuke Kaji, General Manager of AI for Business, explained that information density tends to be sparse in written communication and that voice captures more detail about the problem to be solved. He tied this to Rakuten Mobile, the company's mobile communications business, saying Rakuten democratized the telecom industry and could use that network to democratize innovation with AI agents.